`API_FORCE_IDLE_TIMEOUT=0` opts out of the default idle timeout that Claude Code 2.1.169 restored on Vertex and Foundry. The timeout is 5 minutes. With it in place, a stream that has stalled aborts instead of hanging indefinitely. A user who does not want this default applied sets:

```bash
API_FORCE_IDLE_TIMEOUT=0
```